Months of old conversation dumps and tool outputs turn up in a backup bucket at a furniture maker whose agent drafts assembly instructions. The developer had assumed that Anthropic would expire those copies and never wrote a cleanup job. The agent uses self-hosted sandboxes on Claude Managed Agents (beta).

Anthropic cannot enforce data retention in a customer's environment. Conversation content and tool outputs pass through the worker, the process on your infrastructure that serves sessions, and they stay in your environment. From the moment session content reaches that worker, it is outside Anthropic's data lifecycle controls, and Anthropic has no visibility into what the worker does with it afterward.

Retaining, redacting or deleting that data falls to the team running the worker, under its own policies. The developer decides how long the dumps are useful for debugging and schedules a job that removes older ones from the host and the bucket.